A Claude Enterprise MCP tunnel serves only the organization that created it. TLS encrypts each request from Anthropic as far as the proxy, `mcp-proxy`, which runs in the organization's network. The final hop depends on the route, the entry that points to a Model Context Protocol (MCP) server's internal URL. With an `http://` route, traffic from the proxy to the MCP server is unencrypted.